The comps-analysis skill in Anthropic's financial-services repository (market-researcher plugin) supplies typical ranges for judging whether valuation multiples look reasonable. EV/Revenue, enterprise value divided by revenue, typically falls at 0.5-20x and varies widely by industry. EV/EBITDA, enterprise value over earnings before interest, taxes, depreciation and amortization, is typically 8-25x and fairly consistent across industries. The P/E ratio, price relative to net earnings, is typically 10-50x and depends on growth rate. The skill files these figures under a sanity check named multiple reasonableness.